Graduate students upload journal articles to a reading tool and get one-page briefs back. Since the tool moved from Claude Fable 5 to Claude Fable 5.1, a student has spotted an author's own sentences inside a brief with no quotation marks, as if the assistant had written them.

This is a known difference between the versions. When summarizing documents, Claude Fable 5.1 is more likely than Claude Fable 5 to reproduce passages of the text without marking them as quotations.

The fix is one complete example of a correct response, added to the system prompt. It has three parts: the user's request, the response, and a sentence explaining why that response is correct. For this tool, the example could show a request to brief an article, a reworded brief with one short marked quotation, and a rationale that points out the rewording.